Self-serve linking in Anthropic's Verification Portal has two exclusions. The first concerns Claude in Microsoft Foundry: if your own customers use Claude there through your product, you don't link the Azure subscription, and your Anthropic account team links your Foundry organization in its place. The second concerns Amazon Bedrock: to get Enterprise Frontier Safeguards (EFS) or zero data retention (ZDR) there, you start the link from AWS.